A TRES Finance rollup rule that matches nothing must not be created, and enforcing that zero-match gate takes an exact match count. Grouping sub-transactions at the (wallet, asset, direction) level, which is all the discovery step of `tres-rollup-rules` does, leaves out a candidate's combined filters: fees, method_ids, subtx_type, amount bounds, counterparty and excludeRollups. The `subTransactionRollupRulePreview` query applies them together by running the engine's real `query_sub_transactions`. Running that query per rule, for the exact count and for pre-create overlap awareness, is the work of `tres-rollup-review` in the TRES Finance plugin for Claude Code.